The `profile` scope adds the person's name to the ID token issued by signing in with Claude (beta), and the `email` scope adds the person's email address. Neither one stands alone, because each needs `openid`, the scope that produces the ID token identifying who signed in. An app that wants the identity, the address, and the name together puts all three in the `scope` parameter:

```
openid email profile
```